**The `created_at` filter during pagination**

A `created_at` filter on `GET /v1/sessions` in Claude Managed Agents (beta) has a restriction once paging has begun. If the filter is changed so that it excludes the position of the `page` cursor (the opaque token from `next_page` or `prev_page`), the request returns a 400 error. The remaining filters and `limit`, the page size, are free to differ between paginated requests. The other restricted parameter is `order`, which must match the cursor it is sent with.